**How to ask follow-up questions about one uploaded PDF (C#)**

A reading assistant needs a summary now and further answers over the coming week, all about the same document. With the Claude Files API and the Anthropic C# SDK (12.41.0 or later, no beta header), one upload can serve each of those messages.

1. **Decide how long the questions will keep coming.** If the file gets an expiry through `ExpiresInSeconds` on `FileUploadParams`, that value is fixed at upload and can't be edited afterward. Pick a lifetime that outlasts the final question, since any message referencing an expired file fails.
2. **Upload.** Await `client.Files.Upload(new FileUploadParams { File = ... })` and keep the `FileMetadata` that it returns, called `meta` here.
3. **Record two properties.** `meta.ID` identifies the file in messages. `meta.ExpiresAt` tells you when it expires, and `null` there means it has no expiry.
4. **Send each question** with `client.Messages.Create`, pointing at the ID:

```csharp
var message = await client.Messages.Create(new MessageCreateParams
{
    Model = "claude-opus-5-6",
    MaxTokens = 1024,
    Messages =
    [
        new UserMessageParam
        {
            Content = new List<ContentBlockParam>
            {
                new DocumentBlockParam { Source = new FileDocumentSource { FileID = meta.ID } },
                new TextBlockParam { Text = "List the main arguments in chapter two." },
            },
        },
    ],
});
```

The file travels as a `DocumentBlockParam`, whose `Source` is a `FileDocumentSource` with `FileID` set. Place it in the `List<ContentBlockParam>` before the `TextBlockParam`. For the next question, repeat step 4 with new `Text` and the same `FileID`.